**Q: We're rolling Claude Code out to about 40 engineers through Google Cloud's Agent Platform. Can everyone just use the `sonnet` and `opus` aliases?**

For a multi-user rollout on Agent Platform (formerly Vertex AI), pin specific model versions first. An alias such as `sonnet` or `opus` is a short name, and when nothing is pinned it resolves to whatever default Claude Code has built in for Agent Platform. That causes two problems: the built-in default can trail the newest release, and it might be a model that your GCP project hasn't enabled yet. Pinning means setting the `ANTHROPIC_DEFAULT_*_MODEL` environment variables, such as `ANTHROPIC_DEFAULT_OPUS_MODEL` and `ANTHROPIC_DEFAULT_SONNET_MODEL`, to exact Agent Platform model IDs before your engineers start using it.